**Friendlier names for Claude Code's marketplace settings**

Anyone editing Claude Code settings who finds `extraKnownMarketplaces` and `strictKnownMarketplaces` hard to remember has plainer spellings available. Version 2.1.232 (August 13, 2026) started accepting a friendlier alias for each one. Where a settings file would use `extraKnownMarketplaces`, the alias is `additionalMarketplaces`; where it would use `strictKnownMarketplaces`, the alias is `allowedMarketplaces`.